**Say a part of a Clinical Trial Forecast report comes in well over its word ceiling. What is Claude allowed to cut, and what has to stay?**

The copy-editing prompt of Anthropic's Clinical Trial Forecast skill sets a hard word ceiling for each report part, such as 900 words for a Summary, and gives Claude three ways to reach it. Claude merges subsections about parameters that move the estimate by less than about 2 percentage points into one short subsection. It drops restatements and background. It shortens tables to their load-bearing rows.

Four things may never be dropped: a headline number, a citation that anchors a headline number, a figure, or a table that grounds a load-bearing step.